# Design note: moving an MCP elicitation field from one choice to several

**Background.** Our Model Context Protocol (MCP) server, built on version 2026-07-28, collects a color through an `elicitation/create` form shown in the client. Users asked to choose up to two colors.

**Current field.** It follows `TitledSingleSelectEnumSchema`, which allows one value and gives every option a display title:

```json
{
  "type": "string",
  "title": "Color Selection",
  "description": "Choose your favorite color",
  "oneOf": [
    { "const": "#FF0000", "title": "Red" },
    { "const": "#00FF00", "title": "Green" },
    { "const": "#0000FF", "title": "Blue" }
  ],
  "default": "#FF0000"
}
```

**Proposed field.** We keep the titles and switch to `TitledMultiSelectEnumSchema`:

```json
{
  "type": "array",
  "title": "Color Selection",
  "description": "Choose your favorite colors",
  "minItems": 1,
  "maxItems": 2,
  "items": {
    "anyOf": [
      { "const": "#FF0000", "title": "Red" },
      { "const": "#00FF00", "title": "Green" },
      { "const": "#0000FF", "title": "Blue" }
    ]
  },
  "default": ["#FF0000", "#00FF00"]
}
```

**What changes.**

- The `type` goes from `"string"` to `"array"`.
- The `default` goes from a single string to an array of strings. It is optional in both schemas.
- The three option objects are unchanged, but they move from the top-level `oneOf` into `anyOf` under `items`.
- `minItems` of 1 and `maxItems` of 2 express the new selection range.

**Untitled fields.** The same type rule holds when options have no display titles. `UntitledSingleSelectEnumSchema` pairs `type: "string"` with an optional string default, and `UntitledMultiSelectEnumSchema` pairs `type: "array"` with an optional array of strings. Any untitled field we convert later will change its `type` and `default` in the same way.